**XML tags around small amounts of content**

XML tags, the named angle-bracket markers that wrap a portion of a prompt, can improve clarity for Claude even when the inserted content is short. They are most useful with large amounts of context or data, but their benefit is not limited to those cases. A prompt that generates meal plans is one example. It interpolates only a few values about an athlete, namely height, weight, goal and dietary restrictions, and those values can be grouped together inside a single `<athlete_information>` tag.